**Q: I'm new to Claude Code, and `/usage` shows me some warnings. Do I have to work out each fix by hand?**

No. Claude Code 2.1.305 (October 20, 2026) improved `/usage` so that every warning is written as a one-line fix that names its source, which tells you both what to change and where the warning comes from. Pressing `f` applies the fixes. The same fixes also appear in two other places, VS Code and the `/doctor` command, so you may recognize them there. If your `/usage` warnings don't look like one-line fixes, run `claude --version` and check that you have 2.1.305 or later.